**I was told the only cure for `running scripts is disabled on this system` is loosening PowerShell's execution policy. I'd rather not touch it. Can I still use Claude Code on Windows?**

Yes, and you have two routes that leave the policy as it is. The error comes from the policy blocking the `.ps1` launcher scripts that npm creates, so both routes avoid those files.

One is to call the `.cmd` launchers. `npm.cmd` and `claude.cmd` do what `npm` and `claude` do, and the execution policy doesn't apply to them.

The other is to skip npm and install Claude Code with the PowerShell installer, which installs a binary and not a `.ps1` script:

```powershell
irm https://claude.ai/install.ps1 | iex
```